**Decision guide: which connector should a small-business skill call?**

This guide follows the connector-neutrality rule of Anthropic's small-business plugin. In Cowork, one product can have two registrations: the owner's account-level entry (`<name>`) and the plugin's copy (`small-business:<name>`). The rule counts them as a single connector.

**The owner's entry is live and the plugin copy is unauthorized.** The connector is connected. Call the owner's entry. Do not report the tool missing, and do not ask the owner to authorize the copy.

**Both registrations are authorized.** Use the account-level entry, which already has consent and survives a plugin uninstall. Never call both, and do not ask which one is the source of record.

**Only the plugin copy exists, and it is unauthorized.** Tell the owner once that there are two equal options: authorize it from the plugin's Connectors tab, or add the connector to their account directly.

**Two different vendors are connected in one category, such as two ledgers or two CRMs.** Read both, taking from each what it uniquely holds. A cash balance, revenue total or AR (accounts receivable) figure must come from one place, the source of record. The owner names it in the router's Step 5 multiple-choice question, and the answer holds for the session and can be stored in the business context. State in the output which connector supplied the figure. Summing the same figure across both is forbidden because it double-counts.

**The owner's tool is not in the plugin's connector table.** Reach it through `build-connector`, which checks the connector directory first and goes through Zapier otherwise. Once connected, the tool is a peer within its category.